A travel-booking assistant starts each chat on Claude Fable 5.1 and hands simple follow-ups to an older, cheaper Claude model. Those turns succeed, but the developer notices entries saying that earlier reasoning was dropped, and starts hunting for a bug in how the history is stored.

The entry to check for is `model_binding_mismatch`. Each `thinking` block has a `signature` that records which model produced it. When a conversation reaches a model that cannot read those blocks, the Claude API drops them and reports `model_binding_mismatch` on that model's turns. The routing choice caused the loss; no history was edited.

Count these drops apart from prefix breaks, which arise when the conversation before a block has changed. Report them as reasoning lost by routing, with the conversations and turns affected, beside the prefix-break count, so that the product owner can decide whether to keep the route.